Not every lesson puts paper in students' hands, so the `k12-lesson-plan-creation` skill from anthropics/k12-teacher-skills adds `student_materials` only when there is a printed student page. An oral lesson or K-2 phonics lesson may skip it, and a source-heavy one may pair it with a separate `source_packet`. Teachers always get two documents in `lesson.json`. One is organized by the section structure of the subject file and has the id `lesson_plan`. The other gathers how-to-use, look-fors, misconceptions, the exit-ticket sort and a `fill_table` grid for student notes, and its id is `observation_template`.